**Does every customer on my Bedrock EFS platform need a project?**

*We resell Claude through Amazon Bedrock and were approved as an EFS platform. I assumed every tenant now needs its own Bedrock project. Is that right?*

No. A Bedrock project is required for end customers who use Enterprise Frontier Safeguards (EFS), the program that keeps retained prompts and responses in storage the customer controls. Each of those end customers is isolated in their own project in your AWS account, and EFS is turned on for that project.

End customers who don't use EFS need no project at all. You still create a user profile for each of them, which identifies them to Anthropic, but you can skip creating and enrolling a project.